**Claude can’t read your saved key** is the banner that Claude Desktop on third-party (3P) shows when it can't decrypt the saved API key that its connection uses. While the key is unreadable, the app doesn't start sessions. Connectors set in the same saved configuration aren't listed or started until the app can decrypt the key. The saved file stays as it is.